Self-hosted sandboxes and Self-hosted Claude Managed Agents are two separate features with similar names. A self-hosted sandbox lives on your own infrastructure and runs the agent's tool calls, while Claude still runs on Anthropic's side. Self-hosted Claude Managed Agents goes further and places the whole Managed Agents service on your infrastructure, so you host four parts: the API, the agent loop, the storage and the sandboxes.